**Claude in Chrome can't open a site on a Team or Enterprise plan**

When you're on a Team or Enterprise plan and a website won't open with Claude in Chrome, the person to ask is your admin. Your organization may have limited access, either by permitting only approved sites or by barring that particular site whatever permissions you granted yourself. Admins set such restrictions with allowlists and blocklists, the organization-level controls for Claude in Chrome.